A systems administrator at a publishing house needs to sort out how employees will log in to Claude, how their accounts get set up, who is allowed to do what, and how to keep track of who holds a place on the plan. She is tempted to switch things on and learn as she goes.

Each of her questions maps to an identity and access topic with its own Help Center article: "Set up single sign-on (SSO)," "Set up provisioning," "Roles and permissions," and "Manage members and seats." One more article is titled "Before you turn on single sign-on (SSO) or provisioning," and its title marks it as the one to read ahead of enabling either. All five are linked from the "Reference" list on Claude Academy's "Set up and govern Claude" page.